**Claude Tag endpoints in the Anthropic PHP SDK**

Claude Tag endpoints for Claude Enterprise organizations were added to the Anthropic PHP SDK in version 1.3.0, released on 2026-10-23. Version 1.8.0 (2026-11-10) extended Claude Tag coverage in two places: it added `reply_mode` to Claude Tag Slack channel settings, and it added Claude Tag metrics to the analytics summaries and users reports.